An algebra tutoring service lets students go back and fix a typo in a question that they asked several messages ago. The backend swaps in the corrected text and resends the whole conversation, including the reasoning content that Claude Sonnet 5.6 returned with its earlier answers. Ordinary follow-up questions succeed, yet edited conversations sometimes fail with a 400 error.

The reasoning content travels in thinking blocks, and adaptive thinking is always on for Claude Sonnet 5.6 (`claude-sonnet-5-6`). With this model, editing earlier turns can return a 400 error when thinking blocks are sent back in the request. The tutoring backend does both things together: it alters history and returns the blocks.

Anthropic explains the reason under the topic of preserved thinking, at https://platform.claude.com/docs/en/build-with-claude/preserved-thinking. The developer should read it before redesigning the typo-fix feature, and should audit any other code that rewrites past messages before resending them.